**Channel routines in Claude Tag after their creator leaves**

A channel routine in Claude Tag is a standing job set up in a Slack channel, and it doesn't depend on its creator staying around. It keeps running in three cases: the creator leaves the channel, the creator is removed from your Claude organization, or the creator's Slack account is deactivated. Anyone still in the channel can disable it. Routines set up in a one-to-one direct message with Claude are different, since those are turned off when the person is removed from the Claude organization.